**Which domain rules win when the coordinator blocks one site and the subagent blocks another? Claude Managed Agents, multiagent session.**

All of them apply. Domain lists for `web_search` and `web_fetch` layer, and they never widen. A roster agent's web calls in a multiagent session (beta) are bound by three things: its own `allowed_domains` and `blocked_domains`, those of every agent that called it, and the coordinator's current lists.

Block-lists combine as a union. If the coordinator blocks `a.example` and the subagent blocks `b.example`, the subagent can reach neither. Allow-lists intersect, so when the coordinator allows `c.example` and `d.example` while the subagent allows `d.example` and `e.example`, only `d.example` is left. Listing a domain on the subagent can't grant access that the coordinator's lists withhold.